**Where MCP implementations should send logs**

For a Model Context Protocol (MCP) implementation on a stdio transport, logs can be written to `stderr`, and OpenTelemetry covers observability. Those two choices form the migration path away from the specification's own Logging feature, which was deprecated in revision 2026-07-28 under SEP-2577. New implementations SHOULD NOT adopt Logging. It becomes eligible for removal in the first revision released on or after 2027-07-28, though it may actually be removed later.